**What's the module path for the Anthropic Go SDK, and how is a request built?**

*I typed the repo path from memory, `github.com/anthropics/anthropic-sdk-go`. Is that complete?*

Add the `/v2` suffix, both when installing and when importing:

```bash
go get github.com/anthropics/anthropic-sdk-go/v2
```

```go
package main

import (
	"context"
	"fmt"
	"log"

	"github.com/anthropics/anthropic-sdk-go/v2"
)

func main() {
	client := anthropic.NewClient()
	hello := anthropic.NewTextBlock("Hello, Claude")
	params := anthropic.MessageNewParams{
		Model:     anthropic.ModelClaudeOpus5_6,
		MaxTokens: 1024,
		Messages:  []anthropic.MessageParam{anthropic.NewUserMessage(hello)},
	}
	message, err := client.Messages.New(context.TODO(), params)
	if err != nil {
		log.Fatal(err)
	}
	fmt.Println(message.Content)
}
```

`anthropic.NewClient()` makes the client. The text goes into a block via `anthropic.NewTextBlock`, which `anthropic.NewUserMessage` wraps as a user turn. `anthropic.ModelClaudeOpus5_6` picks Claude Opus 5.6. `client.Messages.New` takes a context and the `MessageNewParams`, and returns a message plus an error. Check the error, then read the reply from `message.Content`.